**Why the help desk is fielding Reconnect tickets**

On Monday, Grace's help desk gets a wave of reports that a company tool in Claude Desktop wants a fresh login. She learns that an administrator edited the managed MCP server's entry on Friday. Changing the entry's `url` or `oauth.scope` makes users sign in again, so the tickets are expected.

Users can also see **Reconnect** when nobody touched the entry. That happens when the authorization server rejects the refresh token or the client, for example with `invalid_grant` or `invalid_client`. It also happens when an access token from a browser sign-in expires and there is no refresh token to renew it.

Grace adds these causes to her team's checklist: first ask whether the URL or scope changed, then check whether the authorization server rejected a token or the client.